**Q: Total beginner here. I'm calling Claude through Vertex AI with Python, and I expected to send a plain prompt, but the function wants something called `messages`. What goes in there?**

The `messages` parameter of `client.messages.create` in the Anthropic Python SDK holds the back-and-forth conversation between you and Claude, much like the history in a chat application. There are two types of messages:

- **User messages** are content written by humans that you want to feed into Claude.
- **Assistant messages** are content that Claude has generated and sent back to you.

In a chat window, for example, "What is quantum computing?" is the user message, and Claude's reply defining it is the assistant message. A first request can contain a single user message.